If your Claude models are the Anthropic-managed offering on Google Cloud, officially Claude Models on Google Cloud (Anthropic managed), the `ant` CLI needs to be told which project and which workspace to use. A browser login with `ant auth login` doesn't apply there. On the command line, the values go in `--google-cloud-project` and `--google-cloud-workspace-id`. In the environment, they go in `ANTHROPIC_GOOGLE_CLOUD_PROJECT` and `ANTHROPIC_GOOGLE_CLOUD_WORKSPACE_ID`. Credentials higher in the CLI's resolution order, such as `ANTHROPIC_API_KEY` or `ANTHROPIC_AUTH_TOKEN`, take precedence when they are present.